The `url` mode of elicitation is the addition made by SEP-1036, a Model Context Protocol (MCP) proposal created on 2025-07-22 and now Final. Elicitation is the existing client capability through which an MCP server asks for input from the user. In `url` mode, the server directs the user to a trusted URL that opens in their browser. The interaction then takes place out of band, meaning that it bypasses the MCP client. SEP-1036 records the design as accepted, and the current MCP specification is authoritative.